A postdoc in a cell biology lab ends the day with papers open in a browser, a half-finished notebook, a job running on the cluster, and a spreadsheet of sample names. She asks whether anyone has built software with this scattered kind of day in mind.

The foreword of Anthropic's Claude Science product guide describes this as the problem the product addresses. A biologist's day, it says, spans literature, experiment design, data wrangling, analysis, figures, and writing. The tools for that work span PubMed, Jupyter, R, a cluster terminal, scientific data renderers, spreadsheets, and more.

Anthropic presents Claude Science, which is in beta, as its answer: an application for every digital step of life science. To judge whether it fits, the postdoc can list her own tasks against those six kinds of work and count how many separate tools she uses for them.